**Q: I've got a Claude Managed Agent half written in PHP and I'm stuck on `tools`. Where do settings for individual tools go, and which namespace do I import the classes from?**

Put the agent toolset in the agent's `tools` array as `BetaManagedAgentsAgentToolset20260401Params::with()`. It takes `defaultConfig` for toolset-wide defaults and `configs` for per-tool settings. The toolset, tool config and policy classes all sit in `Anthropic\Beta\Agents`. This beta example needs PHP SDK 1.0.0+:

```php
use Anthropic\Beta\Agents\BetaManagedAgentsAgentToolset20260401Params;
use Anthropic\Beta\Agents\BetaManagedAgentsAgentToolsetDefaultConfigParams;
use Anthropic\Beta\Agents\BetaManagedAgentsAutoPolicy;
use Anthropic\Beta\Agents\BetaManagedAgentsWebFetchToolConfigParams;
use Anthropic\Beta\Agents\BetaManagedAgentsWebSearchToolConfigParams;

$tools = [
    BetaManagedAgentsAgentToolset20260401Params::with(
        defaultConfig: BetaManagedAgentsAgentToolsetDefaultConfigParams::with(
            permissionPolicy: BetaManagedAgentsAutoPolicy::with(),
        ),
        configs: [
            BetaManagedAgentsWebFetchToolConfigParams::with(enabled: false),
            BetaManagedAgentsWebSearchToolConfigParams::with(enabled: false),
        ],
    ),
];
```

Pass that array as `tools: $tools` to `$client->beta->agents->create()`. Here the default sets the `auto` permission policy, and the two `configs` entries disable `web_fetch` and `web_search`.